**The SendEvents request body in Claude Managed Agents**

SendEvents is the Managed Agents request that delivers events to a session, the running instance of an agent. Its JSON body is an object holding an `events` array. A user's message is one entry in that array, with `type` set to `user.message` and a `content` list of blocks:

```json
{
  "events": [
    {
      "type": "user.message",
      "content": [{ "type": "text", "text": "Hello" }]
    }
  ]
}
```

Managed Agents is in beta, so a raw HTTP call also carries the header `anthropic-beta: managed-agents-2026-04-01`.